A Claude.ai user who has 7 minutes and wants to learn how to bring more order and efficiency to conversations with Claude can turn to Claude Academy. One of its tutorials takes that amount of time and explains how the Projects feature of Claude.ai can streamline a workflow. The title to look for is "Intro to Projects".